**Red flag during Claude Platform on AWS sign-up: "Sign-up failed: Failed to enable OutboundWebIdentityFederation". Should I open a support ticket or start over with a different AWS account?**

Neither is the first move. When that banner appears on your first submit of the sign-up page in the AWS Console, click **Continue** a second time. The message refers to an IAM setting, outbound web identity federation, and its enablement can take a moment to take effect. Once the resubmission goes through, expect a **Sign-up in progress** banner. Stay on that page for the few minutes that sign-up takes, and you'll be redirected automatically to set up your Anthropic organization.